No approval prompt appears when Claude creates or saves a design or slide deck in a chat, or in a scheduled run in the Claude tab, of Claude Desktop on third-party (3P) 19.56994.0 or later. Prompts remain for certain changes, including image or font uploads and files added straight from the user's folders. These are the rules of **Manual** mode. The same release threshold, 19.56994.0, applies to Claude making and editing designs and decks in runs of scheduled tasks.